# Troubleshooting Claude Approvals classifiers

These entries apply to Claude Approvals (public beta for Team and Enterprise organizations), where rules in `.claude/approvals.yml` decide who has to approve a pull request. A classifier answers a question about the change for those rules.

## No answer appears under Classifier results

A classifier's answer normally shows under **Classifier results** in Claude's comment on the pull request. When it's missing, check these points:

1. **The name in the rule.** A custom classifier is named after its folder and prefixed with `repo/`. The definition at `.claude/classifiers/change_risk/def.yml` is written `repo/change_risk` in a rule.
2. **The trigger.** One case in which Claude Approvals runs a classifier is a pull request that opens ready for review and changes a file matched by the rule naming that classifier. Confirm that the pull request touches such a file.
3. **A `reuse` condition.** `reuse` says what continues to count after a push. An answer that a `reuse` condition reads is the exception and doesn't show under **Classifier results**.

## Usage credits are being spent

This is expected when classifiers run. Every run that calls a model is billed to the organization's usage credits.

## `claude/code_review` answers `fail`

`claude/code_review` is the prebuilt classifier that reports whether Code Review passed. `fail` means that a review finished with an Important finding open, so this condition isn't true:

```yaml
if: "claude/code_review = pass"
```

The answer is `pass` when a review finished with no Important finding open. Closing the Important findings can turn `fail` into `pass`, and the policy controls who is able to do that. Name those people in the policy's `findings` lists.